A user who asks "which policy does this affect", requests a "gap analysis" or says "diff this reg against our policies" is describing the job of one particular skill in Anthropic's claude-for-legal repository. A changed regulation, or a material item passed along by the reg-feed-watcher skill, leads to the same place. In each case the regulatory-legal plugin's policy-diff skill is the one to use, and it accepts either the name of the regulation or its text or summary pasted in.